`resumption-2026-10-08` is the beta header for Resumable Messages, the Claude API feature that lets an application resume a paused turn. The feature needs a beta header because its status is beta. It is provided under the customer's agreement with Anthropic, of which the Commercial Terms of Service is one example, together with the Beta Services section of the Service Specific Terms.